**Why skill guidance should be written as standing instructions**

Guidance that has to hold for a whole task works best in a Claude Code skill when phrased as a standing instruction instead of a one-time step. The reason lies in how skills load: after invocation, Claude Code doesn't go back to the file on subsequent turns. What Claude has is the one message added at invocation, which stays in the conversation. Tool pre-approval from the `allowed-tools` field doesn't share that persistence. The message that does persist is the rendered content of `SKILL.md`.